**Decision guide: what goes in this LBO cell?**

Anthropic's lbo-model skill (model-builder agent plugin, financial-services repository) directs Claude to settle each formula cell of an Excel leveraged buyout (LBO) template by consulting three authorities in a fixed order: the template, then the user, then standard practice.

**Is the cell marked as an input or a formula?** Templates often signal this through color coding, borders or shading, and those markings are to be respected.

**Does it already hold a formula?** Some templates come partially filled. Verify that the formula is correct and move on; a working formula is overwritten only on a specific request.

**Does the template hint at the calculation?** Look for a comment or note, a row or column label that makes it obvious, or a pattern in neighboring cells.

**Has the user spoken to it?** The second step is to check for a specified calculation method, stated assumptions that affect the formula, and special requirements.

**Are both silent?** Only then do standard LBO modeling conventions apply. Any assumption made gets documented, and genuine uncertainty goes back to the user as a question.

Two kinds of cell come with extra guidance:

- **A line in sections that must be equal**, as in Sources = Uses. Usually one item is the "plug," or balancing figure. Determine which item that is, and compute it as the difference.
- **A tax line.** Limit its references to the relevant income line and the tax rate, keeping unrelated sections such as debt schedules out of it. Consider also whether losses produce tax shields or are simply ignored.